A hobbyist who loves rocket games wonders what happens if an AI model is left alone for hours with only a goal. Cursor engineer Nate Schmidt tried it as a personal test, described in Anthropic's July 2026 customer story. A few weeks before testing Claude Fable 5, he wired Claude Opus into a programmable space-flight simulator and gave it a one-line prompt: build a rocket and land it on the moon. He let it run on a second monitor for twelve to sixteen hours. In that run, Claude Opus would launch, run out of fuel in orbit, add a lot more fuel, and then fail to clear the atmosphere because the rocket had become too heavy. The run ended with no result.